Bloomreach Search merchandising, catalogs, categories, and performance data can all be read by Claude, provided the signed-in user is permitted to see them. So can the Marketing and analytics side of Bloomreach, which covers projects, customers and events, segmentations, campaigns, scenarios, reports, catalogs, and the configuration related to them. Together these make up the read access of Loomi Connect, a Claude marketplace plugin.